The Claude Console deployment form creates scheduled deployments for Claude Managed Agents (beta), which start agent sessions on a cron schedule. It has one current gap for self-hosted environments: the form does not offer memory stores for them. Such deployments do support memory stores, and you attach them through the API or the SDK instead.